`docker-compose.yaml` is one of two places where your own MCP server can live when it replaces the sample in the MCP tunnels quickstart for Claude Platform (research preview). Define it there as a service, or run it separately on the same Docker network. Either way, the server needs its own entry under `routes` in `config/mcp-proxy.yaml`. The names and port in the second line here are illustrative:

```yaml
routes:
  echo: http://hello-mcp:9000
  inventory: http://inventory-mcp:8000
```

Finish with `docker compose restart mcp-proxy`.